A debate-practice app shows a badge when a backup model answered in place of Claude Fable 5.2 (`claude-fable-5-2`). The developer looks for `fallback` blocks in the content, yet the badge misses some turns.

The app uses the Claude API's server-side refusal fallbacks (beta `server-side-fallback-2026-07-01`), which re-run a declined request on another model. Sticky turns are served by the fallback model but carry no `fallback` block. The signal that covers them is an entry of type `fallback_message` in `response.usage.iterations`. In the Python SDK:

```python
fallback_ran = any(
    entry.type == "fallback_message" for entry in response.usage.iterations or []
)
if fallback_ran and response.stop_reason != "refusal":
    print(f"Served by {response.model}")
```

The `stop_reason` check is needed because the fallback model can itself refuse. When both conditions hold, `response.model` names the model that served the response, ready for the badge.